**How do I look up a single group in our Claude Enterprise org when I already have its ID?**

Call `GET /v1/organizations/rbac_groups/{rbac_group_id}` on the Admin API. It returns that one group, and your Enterprise Admin API key needs the `read:rbac_groups` scope. In the Python SDK the method sits under the `beta` namespace:

```python
client = anthropic.Anthropic()

group = client.beta.organization.rbac_groups.retrieve(
    "rbac_group_01UvWxYzAbCdEfGhIjKlMn"
)

print(group.id, group.name, group.source_type)
```

The result exposes `id`, `name` and `source_type`. That last field tells you whether your enterprise created the group itself (`direct`) or your identity provider provisioned it (`scim`). Group endpoints exist only for Claude Enterprise (claude.ai) organizations, so a Claude Console organization cannot use this call.